**Collecting failure details to share with Anthropic**

Output that you send to your Anthropic account team about a failed CloudFormation deploy shouldn't carry your AWS session token. While setting up customer-owned storage for Enterprise Frontier Safeguards (EFS, in beta), look for the reason in the stack's **Events** tab in the AWS CloudFormation console, or with the two read-only commands under the deploy command in **Create in AWS**. Send everything if it's still unclear. The flag to avoid on any command, because it can include the token, is `--debug`.